On a shared project, a platform engineer notices that edits to Claude Code's configuration get picked up in the middle of working sessions. She wants a script to inspect each change and keep unwanted ones from being loaded.

Claude Code's `ConfigChange` hook fits. A hook is a command that Claude Code runs automatically at a lifecycle event. When a `ConfigChange` hook exits with code 2, Claude Code blocks the reload that follows the change.

```json
{
  "hooks": {
    "ConfigChange": [
      {
        "hooks": [
          {
            "type": "command",
            "command": "node",
            "args": ["${CLAUDE_PROJECT_DIR}/.claude/hooks/check-config.js"]
          }
        ]
      }
    ]
  }
}
```

Two limits apply. What gets blocked is the reload, the step after the change. And `policy_settings` is an exception: exit code 2 doesn't block the reload for it.